`/claude-api migrate this project to the latest Claude Opus model` is a prompt for Claude Code. Entering it asks Claude Code to migrate your project's code to a newer model. If the project calls Claude in Microsoft Foundry, remember that `model` takes a deployment name, which matches the model ID only when the default name was kept.

```text
/claude-api migrate this project to the latest Claude Opus model
```